Working out which company a Salesforce contact belongs to comes down to a count of matches in the `crm-autopilot` skill, part of Anthropic's small-business plugin. One existing Account that fits the contact's email domain leads to a proposal of that Account. Zero matches or multiple matches lead to an empty value, and the skill directs Claude to tell the owner that the company was left unset. The field that is proposed or left empty under this rule is `AccountId`.